Imagine an organization with five running workspaces on Claude Platform that now decides new workspaces must use Enterprise Frontier Safeguards (EFS, beta) controls. A sixth workspace, created afterward, falls under that decision, but the original five aren't altered by it. Each of them changes through the separate step of turning on EFS for that workspace. This is the scope of **Policy for new workspaces**, the organization-level setting in the Claude Console.